**Choosing between a shared and a personal saved workflow**

Teammates who clone your repository get a saved Claude Code dynamic workflow (a multi-subagent script run as a command) if it is stored in the project's `.claude/workflows/` directory. A workflow meant for you alone, usable across all your projects, belongs in `~/.claude/workflows/`, or in `workflows/` under the `CLAUDE_CONFIG_DIR` path when you have set that. Should your personal workflow seem to be ignored, check for a name collision: the project version takes precedence over a personal one with a matching name.